De novo designed protein binders can be validated with independent re-prediction and controls by a skill in the anthropics/life-sciences marketplace for Claude Code. The same workflow profiles the binders' developability and produces a dossier that records what went unchecked. Every result it gives is a computational prediction. The skill is Binder Gauntlet, installed after adding the marketplace with:

```bash
/plugin install binder-gauntlet@life-sciences
```